A partner building on Claude Managed Agents, currently in beta, may choose whether to show Claude branding in its product at all. Leaving it out is acceptable. Choosing to mention Claude, for example in a menu or beside an agent's name, brings a set of naming and visual rules into play. Anthropic calls those rules the Managed Agents branding guidelines.